Three focused workers often get better results than five scattered ones, and that observation governs when to grow a group of cooperating Claude Code sessions. The question to ask before adding another instance is whether the job gains from more work happening at the same time. If it does not, the group should stay at its current size. This rule of thumb belongs to agent teams, the experimental, opt-in Claude Code feature in which a lead session assigns tasks to teammates.